Fixing a typo in a user message from three turns ago looks harmless, but on the Claude Messages API it can break the next call. The same goes for changing the system prompt or the tool list once a request has gone out. A 400 error becomes possible when the altered request also sends `thinking` blocks back to a model with preserved thinking. To avoid it, leave `system`, `tools` and the earlier messages exactly as sent until the conversation ends.